**Q: Our product lead wants the eval report for our Claude-powered classifier to be easy to read. Should I roll precision, recall and the rest into one headline score for her?**

Keep them apart, with each confusion-matrix metric in its own column: precision (how many flagged items are correct), recall (how many real positives get flagged), specificity (how many negatives are left alone) and false-positive rate (how many negatives get wrongly flagged), next to overall accuracy.

Separate columns make the tradeoff visible. If a new prompt raises precision while recall drops, she can see both movements and decide which side she cares about for the product. That decision belongs to the app's owner, and a single rolled-up score would hide the information she needs to make it.